A platform engineer created a session and saw the sandbox start to come up, but about fifteen seconds later a script exited with an error. He has been waiting for a second attempt, and none has come.

None will. In the NVIDIA OpenShell sandbox quickstart for Claude Managed Agents (anthropics/claude-quickstarts), `on-work.sh` is the script that runs once per work item and launches the worker inside the session's sandbox. If it exits non-zero, nothing retries that work item and the session stays stuck. The remedy is to fix whatever `on-work.sh` logged and then create a new session with `ant beta:sessions create`.

His timing points to a known cause. An exit about 15 seconds after the `(creating)` line, with `ControlSupervisorStartFailed`, indicates rootless Docker. The debugging table in `../CLAUDE.md`, one directory above the quickstart, has a row for that case.